**Q: Clerk plugin for Claude: which frameworks, and how do I get examples?**

The Clerk plugin's Claude marketplace listing names three frameworks: Next.js, React and Expo. It follows them with "and more", so the list is open-ended, although the listing does not name the additional frameworks. The examples are framework-specific, and according to the listing, developers get them through natural language prompts. In practice that means describing the need to Claude in ordinary words. A developer working in Next.js might ask for a route protection example, and one working in Expo might ask for a sign-in flow, since both topics are among those that the Clerk listing says its SDK snippets and implementation patterns cover.